**Where do the example agents in the launch-your-agent interview menu come from? Can the project's authors put their own ideas in it?**

Only officially grounded examples are allowed in that menu. This is the sourcing rule in the CLAUDE.md of the anthropics/launch-your-agent repository, whose Claude Code skill interviews a founder about what to build on Claude Managed Agents. The examples bank, at `.claude/skills/launch-your-agent/references/examples-bank.md`, holds archetypes that are each traced to an official cookbook or doc. The project's own ideas do have a home, but a separate one: §5 of the examples bank, known as the other-ideas backlog. They stay out of the interview menu.